The eligibility mark for Enterprise Frontier Safeguards (EFS), and whether the platform removed it, determines how two readings of a user profile are handled. An empty `programs.efs` (`null`; Python, Rust: `None`; Ruby: `nil`; Java: `Optional.empty()`) is expected after removal; with no removal, the platform follows "A customer has no status." A feature the platform relies on that reads `inactive` without removal is a question for the Anthropic account team. Customers who get zero data retention (ZDR) instead of EFS are the exception to that `inactive` step and follow the rules for stopping ZDR.